**`user_...`, `apikey_...`, `wrkspc_...`: ID prefixes in the Claude Admin API**

Each of these prefixes marks the kind of resource that an ID refers to. `user_...` identifies an organization member, `apikey_...` an API key and `wrkspc_...` a workspace. Methods under `client.beta.organization` in the Anthropic Python SDK take such an ID to select the resource that they act on, as these three calls show.

```python
client.beta.organization.users.remove("user_...")
client.beta.organization.api_keys.update("apikey_...", status="inactive")
client.beta.organization.workspaces.rate_limits.list("wrkspc_...")
```